**An Outlook message after a Bedrock lockdown**

An executive assistant opens Claude for Outlook and sees "Your admin needs to grant you access". The day before, IT had restricted the company's Amazon Bedrock role by setting "Assignment required?" to Yes on Anthropic's Microsoft Entra application, assigning only the analysts who use Excel.

That setting reaches beyond Bedrock. Requiring assignment covers every Claude for M365 sign-in through the application. With Anthropic's application (`c2995f31-11e7-4882-b7a7-ef9def0a0266`), this includes per-user configuration, a bootstrap endpoint and Claude for Outlook's mailbox features. The message is what an unassigned user sees in Outlook.

The administrator opens the application under Enterprise applications in the Microsoft Entra admin center and adds the assistant under Users and groups. The correct order is to assign everyone who relies on those features first and turn the setting on afterward.